Two developers at a small software studio each want their work listed where Claude users can find it. Tomás has built a server that runs on the user's own computer. Wen has built a connector that is hosted remotely, and she is also finishing a plugin. They assume one submission route covers everything.

There are two routes, and the type of work decides which one applies. Tomás's project is a desktop extension, meaning a local MCP (Model Context Protocol) server for Claude Desktop. To list it in the directory, he submits it through the desktop extension submission form. Wen's remote connector and her plugin do not go through that form. Both are submitted through the developer portal instead.